A familiar JSON output schema that compiled earlier can start failing in Claude structured outputs after the organization sends a flood of other schemas. Compile time is shared out per organization, and many different schemas can use up that share. Cutting the number of distinct schemas helps, and so does waiting before a retry. The failure is a 429 `rate_limit_error` with code `schema_compilation_rate_limit_exceeded`, or a 529 error on Claude Models on Google Cloud (Google managed) and Amazon Bedrock. If the API is simply busy compiling and returns 529 `overloaded_error`, the response is to retry later.